**Worked example: checking AgentsVerify against a need**

Suppose a team has assembled a list of email addresses for an outreach campaign. It wants fewer bounces, which are messages returned as undelivered, and it does not want to discard addresses that work. Some of the addresses belong to catch-all domains, where the mail server accepts mail for any address at the domain. A team member opens the AgentsVerify listing in the Claude marketplace on claude.com and works through three questions.

**Does the timing fit?** The team has not sent anything yet. According to its listing, AgentsVerify verifies email lists before outreach, which is the stage that the team has reached.

**Do the goals match?** The listing gives two purposes for the verification: reducing bounces and keeping more valid contacts. It adds that this extends to catch-all domains. All three of the team's concerns therefore appear in the description, and the team member records them as claims that the listing makes.

**What comes with the plugin?** One component is listed as included, a connector called Agentsverify. The host that this connector reaches is `api.agentsverify.dev`. The team member writes down both names, because the plugin (AgentsVerify) and its connector (Agentsverify) differ only in the capitalization of one letter.

With those answers in hand, the team member can follow the listing's "Add to Claude" link, which opens in a new tab.